A bank's desktop administrator wants developers' old work to reappear without any clicks.

In Claude Desktop on third-party (3P) deployments, the boolean `claudeAiImport.automatic3pImport` copies the computer's earlier third-party sessions once, in the background, independent of `claudeAiImport.enabled`. Unset means off, except in Admin Console organizations. Without the Admin Console, he also sets `deploymentOrganizationUuid`; only sessions stored before then are copied.

Most copied chats and tasks continue without confirmation. Without asking, it also copies items such as:

- Memory, global and project instructions, Instructions for Claude, and project descriptions, used at once, unreviewed.
- Project and task folders, which Claude can read and change.
- Scheduled tasks, which run if they were on. One in Auto or bypass permissions mode gets Auto mode if its tab offers it (`autoModeEnabled`).
- Artifacts.
- Uploaded plugins, which can run programs, unless `userPluginUploadsEnabled` is off.
- Saved skills, unless `skillCreationEnabled` is off.